Anthropic's chain-seams guide for the Small Business plugin examines the instruction to pass a figure from Step 1 of a chain into Step 2 so that "both halves steer by one number." It calls this right when both steps measure the same thing and catastrophic when they do not. In its example business, Q2 2026 revenue is USD 971,794 in QuickBooks for the whole company and USD 23,653 in Shopify for the online store. Giving the QuickBooks total to a growth skill credits the ads with revenue they could not reach, so the reported ad return is enormous and fictional.